**How does the client find my sandbox profile?**

*I've written `configs/customer.json` (type `user_oauth`) and the matching credentials file for a Linked billing customer. How do I tell the client in the sandbox to use them?*

Two environment variables do it. `ANTHROPIC_CONFIG_DIR` takes the configuration directory, meaning the parent that holds both `configs` and `credentials`. `ANTHROPIC_PROFILE` takes the value `customer`. With an example directory path:

```bash
export ANTHROPIC_CONFIG_DIR=/sandbox/anthropic
export ANTHROPIC_PROFILE=customer
```

The Anthropic SDK, Claude Code, and the Claude Agent SDK can read the customer's OAuth access token through such a profile. Also unset other credentials in the sandbox, since they can take precedence over it. Claude Platform OAuth is in beta.